A solutions architect has taken over a research assistant that hands parts of its work to other agents. Before changing anything, he needs to know which helpers the lead agent is allowed to start.

The Anthropic Terraform provider, which is in public beta, answers this through the `anthropic_beta_bedrock_agent` data source for Managed Agents agents on Amazon Bedrock. Its `multiagent` attribute holds the multiagent orchestration configuration and has one read-only nested attribute, `coordinator`. Inside it, the `agents` list holds the agents the coordinator may spawn as session threads, each resolved to a specific version. He should expect `multiagent` to be null when the agent is single-threaded, so the path below applies to an agent that has this configuration.

```hcl
data "anthropic_beta_bedrock_agent" "lead" {
  agent_id = var.agent_id
}

output "helpers" {
  value = data.anthropic_beta_bedrock_agent.lead.multiagent.coordinator.agents
}
```